Stored conversations that contain Claude Mythos 5.2 thinking blocks, the model's reasoning from earlier turns, should be replayed through a suitable account. The API drops Claude Mythos 5.2 thinking blocks that another account produced. To keep them, send each conversation through the account that produced it or through an account linked to that one. Code that currently replays saved conversations through a different account needs this check when migrating from Claude Mythos 5.1.